**A thread stays `running` for hours, then reports `retries_exhausted`**

A primary thread in Claude Managed Agents with async tools (a beta) can sit in `running` after a non-budget stop with no call waiting on you. Your message or interrupt ends this state. Without one, a few hours pass, a `session.error` event arrives, and the idle reason is `retries_exhausted`. The cause is scripts that the server paused over the agent's large unread output. Subagent threads avoid this wait because their paused scripts are ended, as are the primary thread's after an error of retry status `exhausted` arising outside a model request, the stop where a message ends scripts.